**Q: Our server keeps returning deny, yet the requests go through to Claude anyway. Is Inference hooks broken?**

Check **Mode** first, because that is how shadow behaves. Inference hooks in Claude Enterprise have three enforcement states:

- **Off:** **Enforce verdicts** is off. Nothing is inspected, and your AI security server is never contacted.
- **Shadow:** **Enforce verdicts** is on and **Mode** is **Shadow mode**. The server gets what you chose to check and sends back verdicts, but a deny blocks nothing.
- **Enforcing:** **Enforce verdicts** is on and **Mode** is **Allow the request** or **Block the request**. A deny stops the request.

Your server is receiving traffic, so you aren't off. If **Mode** shows **Shadow mode**, choosing either of the other two options makes denies take effect.